A user choosing a faster setup for a Claude API workload gets to see which other model x effort x thinking configurations tied with each winner, and whether each winner reaches the latency target, if one was given. A measured latency search reports both alongside its two results: the best at no more than today's cost and the best within the cost limit. The list of configurations level with a result is known as its tied set.